**What a guardrail establishes on Claude Platform**

A guardrail is an enforced limit on what your own customers (end customers) can instruct Claude to do, on what they can get back, or on both. Guardrails make a Claude Platform offering non-promptable, while a promptable offering leaves both instructions and output open-ended. Classification asks two questions: can end customers direct Claude in their own words, and can they receive whatever they request? A "no" to either one counts only when the product enforces it. Writing a system prompt doesn't meet that bar by itself.